**Q: I'm parsing computer-control tool calls from the Claude beta Messages API. How many different block types can show up, and is there one type that covers them all?**

One type covers them: `BetaComputerToolUseBlock`, a union of 17 block types for the computer toolset, which is the set of keyboard, mouse and screen actions. Each member of the union corresponds to a single action.

The keyboard actions are `key`, `hold_key` and `type`. The cursor and mouse actions include `cursor_position`, `mouse_move`, `left_mouse_down`, `left_mouse_up`, `left_click`, `left_click_drag`, `right_click`, `middle_click`, `double_click` and `triple_click`. The remaining four are `scroll`, `wait`, `screenshot` and `zoom`. Type names follow the action, so `hold_key` is represented by `BetaComputerHoldKeyToolUseBlock` and `triple_click` by `BetaComputerTripleClickToolUseBlock`.